**`user_profile_not_billable` overlaps with its sibling code**

`user_profile_not_billable` and `user_profile_billing_not_authorized` are both `403` codes in linked billing (Claude Platform OAuth, beta), and a single request can match causes of each. When it does, the Claude API may return either one. A request that uses the wrong credential for a customer who also isn't linked is one such case. Treat the pair together in your error handling. If the causes listed for the code that you received don't account for the refusal, go through the causes of the other.